Midway through a long coding session with Claude Opus 5.6, a harder step may warrant more thinking, and the developer would like the prompt cache to survive the change. Claude Opus 5.6 allows this on supported platforms only, as do Claude Fable 5.2 and Claude Mythos 5.2. The mechanism is an `output_config` supplied per message, which switches the effort level (the token-spending control) mid-conversation. Claude Platform calls this per-message effort.